**Pre-Launch Checklist for a TypeScript Client of Claude Managed Agents Streams**

Work through these items before shipping a client that reads Claude Managed Agents events (beta) over SSE and renders live previews, the incremental `event_delta` text that precedes each buffered `agent.message`.

1. **The stream opens before anything is sent.** With `openStream` and `sendMessage` as your own wrappers for opening the SSE connection and posting a message, the order is:

   ```ts
   const stream = await openStream(sessionId);
   await sendMessage(sessionId, text);
   ```

   Swapping the lines loses, on that stream, every event emitted before it opened.

2. **Each URL matches its level.** A session streams from `/v1/sessions/{id}/events/stream` and a thread from `/v1/sessions/{sid}/threads/{tid}/stream`. No `/threads/{tid}/events/stream` route exists. A bad path or ID returns 404.

3. **The preview values are valid.** `event_deltas[]` accepts `agent.message` and `agent.thinking`, with a ceiling of 100 values. Another value, or a longer list, returns a 400 that names `event_deltas`.

4. **The right thread is being read.** A connection previews its own thread and no other. When buffered events arrive without `event_start` or `event_delta`, either this connection didn't opt in or the turn ran on a different thread. `GET /v1/sessions/{sid}/threads` helps you find which thread ran.

5. **Preview text is never saved or acted on as the final message.** Previews are best effort, and the server may shed deltas under load. Take the final text from the buffered `agent.message`, which arrives complete regardless of shedding.